Tide tables for a sailing club's trip planner come from one web service, `api.example.com`. The club's volunteer developer has been pasting the tables into prompts by hand, because her Claude agent's cloud workspace is set up with limited networking. She would like that one address to be reachable.

Claude Managed Agents (beta) handles this in the environment's configuration. A cloud environment with `"type": "limited"` networking takes an `allowed_hosts` array that lists the specific hosts it may reach. The array sits inside the `networking` object, next to `allow_package_managers` and `allow_mcp_servers`:

```bash
curl -X POST https://api.anthropic.com/v1/environments \
  -H "Content-Type: application/json" \
  -H "x-api-key: $ANTHROPIC_API_KEY" \
  -H "anthropic-version: 2026-10-21" \
  -H "anthropic-beta: managed-agents-2026-04-01" \
  -d '{
    "name": "restricted-env",
    "config": {
      "type": "cloud",
      "networking": {
        "type": "limited",
        "allow_package_managers": true,
        "allow_mcp_servers": true,
        "allowed_hosts": ["api.example.com"]
      }
    }
  }'
```

The networking `type` stays `limited`, and the tide service's host is named explicitly.